**The wording used to ask Claude for a chunk's context**

To obtain a description that can be embedded together with a chunk, the Claude Cookbook contextual retrieval guide of September 13, 2024 uses fixed wording. The prompt opens with "Here is the chunk we want to situate within the whole document" and supplies the text between `<chunk>` and `</chunk>`. It closes with "Please give a short succinct context to situate this chunk within the overall document for the purposes of improving search retrieval of the chunk. Answer only with the succinct context and nothing else." The Python variable holding it is `CHUNK_CONTEXT_PROMPT`.

```python
CHUNK_CONTEXT_PROMPT.format(chunk_content=chunk)
```